# Code review: a launch script written before Claude Code 2.1.300

The script under review starts a remote control session, and its comments record the author's assumptions.

```bash
#!/bin/bash
# Run the session sandboxed
claude remote-control --sandbox

# Notes:
# - background commands may outlive exit in fullscreen mode
# - the claude-api skill tidies up Managed Agents sessions
```

**Comment on `--sandbox` (blocking).** This flag never did anything, and neither did `--no-sandbox`. Claude Code 2.1.300, released October 14, 2026, removed both from `claude remote-control`, and passing either one made the command exit with an error. Drop the flag and set `sandbox.enabled` in settings to sandbox the sessions.

```bash
claude remote-control
```

**Comment on the first note.** It describes older behavior. In fullscreen mode, background commands could previously be left running, but 2.1.300 changed exit to force-kill any that were still alive 1.5 seconds after the request to stop.

**Comment on the second note.** Don't count on automatic cleanup. The same release changed the `claude-api` skill to keep Managed Agents sessions where they were unless you asked it to archive or delete them.

**Suggested addition.** Mention transcripts for anyone debugging these sessions. As of 2.1.300, local session transcripts also held each API request's system prompt, tools and parameters, which let a transcript that you chose to share reproduce a request exactly.